**Q: Did version 1.1.0 of the Anthropic Java SDK include any performance work, or only features?**

It included one performance improvement. Version 1.1.0 of the Anthropic Java SDK, released on 2025-04-03, cached the parsed type in `HttpResponseFor`. This was a change in the client, listed separately from the release's features. Those features included an enum validation method, an exposed request body setter and getter, more lenient datetime deserialization, and more robust union deserialization. On the API side, 1.1.0 extracted `ContentBlockDelta` events into their own schemas. Versions 0.9.0 (2025-03-25) and older predate the `HttpResponseFor` caching.